**Q: How does the Claude apps gateway prove its identity to our IdP's token endpoint? Our Microsoft Entra app registration uses a certificate credential, not a secret.**

The `token_endpoint_auth_method` key in the `oidc` block of `gateway.yaml` decides that. It accepts `client_secret_basic`, `client_secret_post`, or `private_key_jwt`. When you leave it unset, the Claude apps gateway picks one of the two `client_secret` methods based on what the identity provider (IdP) advertises, so certificate use has to be selected explicitly.

For certificate client authentication, set `token_endpoint_auth_method: private_key_jwt` and leave out `client_secret`. Then add a `client_assertion` block with `private_key_pem` for the private key and `certificate_pem` for the certificate. This setup requires Claude Code v2.1.284 or later on the gateway server.